**Three conditions for a meaningful test call**

Pick an internal use organization, a workspace in it that has Legacy zero data retention (Legacy ZDR), and a supported Covered Model (Covered Models are those that require data retention). Then send one request. If it goes through, the organization holds the data retention exemption, which the Enterprise Frontier Safeguards (EFS, beta) application covers. If it fails with a data retention error, check the model before blaming setup: a model outside the exemption's support fails exactly as a request without the exemption does. This procedure is the same for Claude Platform, Claude Platform on AWS and Claude Models on Google Cloud (Anthropic managed).